`checkout` selects the branch of a GitHub repo mounted in a Claude Managed Agents session (beta `managed-agents-2026-04-01`, raw HTTP). It is an object with `"type": "branch"` and the branch's `name`. Two sibling fields in the same `github_repository` resource complete the mount: `mount_path` says where the repo is placed, and `authorization_token` carries the GitHub token.

```json
{
  "type": "github_repository",
  "url": "https://github.com/owner/repo",
  "mount_path": "/workspace/repo",
  "authorization_token": "ghp_...",
  "checkout": { "type": "branch", "name": "feature-branch" }
}
```

The object is an entry of the `resources` array on `POST /v1/sessions`.